Deletion by the developer is what ends the storage of an agent's transcript on Claude Platform. Until that step is taken the transcript stays in place, because it belongs to a stateful resource: the session in Claude Managed Agents. This beta feature, offered on the Claude API and Claude Platform on AWS, falls outside zero data retention (ZDR) eligibility unless it is self-hosted under Legacy ZDR.